**Decision Guide: Eligibility and Track Choice for Claude Campus Ambassadors**

These questions show how a student fits the requirements of Claude Campus Ambassadors, Anthropic's campus program. The program is closed for Fall 2026.

**1. Are you 18 or older, with work authorization in your country of study?** Both conditions must be met to participate.

**2. What is your stage of study?** The answer determines the track.
- Undergraduates lead a Claude Builder Club.
- Master's students in STEM or the humanities lead Claude Campus Conversations.
- PhD students and postdoctoral researchers lead Claude Science workshops.

**3. Does your location matter?** Students anywhere in the world can apply to any of the programs. One caveat affects the Grad and PhD programs, which may select from a smaller pool of schools during the initial pilot period.

**4. How well do you know Claude?** Anthropic expects some level of AI fluency and Claude proficiency, but it does not require expertise in every area. The PhD Track is more specific, as Anthropic looks there for scientists who are actively using Claude in their research.

**5. If you are a researcher, does the work suit you?** The PhD and postdoc track is meant for people using AI to advance research. Its ambassadors lead a community of AI-native PhD scientists and postdocs on campus and organize Claude for Science workshops. They also join speaker events with Anthropic's math and science teams and get to engage with Anthropic scientists on workshops and research.